**`--use-anthropic-git-proxy` and `CLAUDE_RUNNER_USE_GIT_PROXY`**

`--use-anthropic-git-proxy` is the flag that turns on the Anthropic git proxy for a Claude Code self-hosted runner, so that Anthropic serves git for the runner's sessions. Add it to the runner's command, or set the equivalent variable in the runner's environment:

```bash
CLAUDE_RUNNER_USE_GIT_PROXY=1
```

Turning the proxy on deletes and replaces the global git config of the user the runner runs as, so use a dedicated user or a container. Self-hosted environments are in public beta on Team and Enterprise plans.